**Worked example: reading the latency of an earnings call summary on the Claude API**

A trading desk uses the Claude API to summarize earnings calls. Such a summary loses value as the market reacts, which makes it one of three typical cases for lower latency. The other two are real-time experiences, such as a call center voice agent, and time-sensitive dependencies, such as a fraud check that has to clear before payment authorization times out.

Suppose one call is timed, with invented figures. The first text appears after 2 seconds, the summary finishes at 12 seconds, and 500 output tokens are generated in between.

- Time to first token (TTFT), the wait to see any response, is 2 seconds.
- Time to last token (TTLT), the wait for the whole final response, is 12 seconds.
- Output tokens per second (OTPS), the generation rate between the two, is 500 / (12 − 2) = 50.

The team then notices that every request repeats the same long instructions, and that follow-up questions resend the full conversation. Input token management addresses both. They trim what each call sends, turn to prompt caching so that the shared prefix stops being reprocessed, and pre-warm that cache. For follow-ups they use message threads, which avoid resending the conversation.

One more change concerns the interface. The app had shown nothing until the response was complete. The team now streams the output and displays a loading state while the model works, which reduces how long the wait feels to a trader.